Kenji maintains an invoicing service and wants Claude to pass documents between a chat and his server. Every other tool works in his trial, yet no file ever moves, and he has been adding log lines for an hour to find where the documents get lost.

Nothing is lost on his side. Kenji added his MCP (Model Context Protocol) server to Claude as a custom connector, meaning by its URL, and Claude doesn't transfer files for a custom connector. File transfers are one of the exceptions to the rule that custom connectors run like connectors from the Connectors directory. To test them, a developer uses a connector added from their own directory listing. Kenji can keep the custom connector for checking his other tools, then add the connector from his listing and run the file tests through that one.